**Worked example: counting tokens across three Claude models with the OpenAI Python SDK**

Suppose you want to see how many tokens `claude-opus-5-6`, `claude-sonnet-5-6` and `claude-haiku-5-5` spend on one prompt, and your existing scripts use the OpenAI SDK. Anthropic's OpenAI SDK compatibility layer lets an official OpenAI client talk to the Claude API once you change the base URL, key and model name. It is available for every Claude model through the Messages API on the Claude API, so one loop covers all three.

```python
import os

from openai import OpenAI

client = OpenAI(
    api_key=os.environ.get("ANTHROPIC_API_KEY"),
    base_url="https://api.anthropic.com/v1/",
)

for name in ["claude-opus-5-6", "claude-sonnet-5-6", "claude-haiku-5-5"]:
    response = client.chat.completions.create(
        model=name,
        messages=[{"role": "user", "content": "Explain a hash table."}],
    )
    usage = response.usage
    print(response.id, response.created, response.model)
    print(usage.prompt_tokens, usage.completion_tokens, usage.total_tokens)
    print(response.choices[0].message.content)
```

A personal or service account key scoped to the organization also needs the `anthropic-workspace-id` header on every request.

The first `print` labels the row with `id`, `created` and `model`. Those three top-level fields are fully supported, as is `object`. The second prints the three supported usage counts: `usage.prompt_tokens`, `usage.completion_tokens` and `usage.total_tokens`. A finer breakdown is not on offer here, because `usage.prompt_tokens_details` and `usage.completion_tokens_details` come back empty on every call.

Indexing `choices[0]` loses nothing, since the `choices[]` array holds exactly one entry. To collect five samples per model, send five requests. Setting `n` to anything other than 1 returns a 400 error.

This kind of comparison is what the layer is primarily meant for. For most use cases it is not considered a long-term or production-ready solution.